**Active tag keys and keys per request**

The organization limit and the request limit for project tags, a beta feature of the Claude Admin API, share one figure. An organization can hold 64 active tag keys. Separately, a single request to set tags on a project can name 64 tag keys, and keys that the request removes are part of that count. A request that sets 10 keys and removes 54 sits exactly at the request limit.